**I keep seeing Outreach pop up among the Claude plugins, and I assumed it was just an email tool for sales reps. Is that how it describes itself?**

No, its self-description is broader than that. Outreach's listing in the Claude marketplace on claude.com calls Outreach "an end-to-end AI Revenue Platform for all go-to-market teams." That wording covers every go-to-market team and presents the product as spanning the revenue process end to end. Email is one of the things the Outreach plugin can search, through a tool named `emails_search`, but the plugin's tools also reach Kaia meetings, sequences, prospects, accounts, opportunities and users.